**Q: I know MCP uses -32602 for unknown tools. What should my server return if someone asks for a prompt that doesn't exist, or sends a stale paging token?**

The same code. In Model Context Protocol (MCP) 2026-07-28, `InvalidParamsError` (`-32602`) also applies to prompts and to pagination.

For prompts, return it when the prompt name is unknown or when required arguments are missing:

```json
{
  "code": -32602,
  "message": "Unknown prompt: invalid_prompt_name"
}
```

For pagination, the paging token is called a cursor, an opaque string representing the current position in paginated results. Return `-32602` when the cursor value is invalid or expired:

```json
{
  "code": -32602,
  "message": "Invalid cursor"
}
```

A stale token falls under the expired case, so it gets this error too.